Pricing for Claude Opus 5.5 (`claude-opus-5-5`) was set at $4 / $20 USD per MTok (million tokens) when the model launched on September 22, 2026. That was lower than the $5 / $25 USD charged for Claude Opus 5. On the same date, fast mode became available for Claude Opus 5.5 on the Claude API, with research preview status.